A technical lead inherits a Unity virtual classroom from a colleague who left. The code talks about "meetings" in some places and "sessions" in others, and she cannot tell which Zoom product it was built on.

Settling that question is the first check in the Video SDK Unity runbook of the partner-built Zoom plugin, found in Anthropic's knowledge-work-plugins repository. The runbook calls it confirming the integration surface. She first confirms that the app is a Video SDK custom session flow for Unity and not Meeting SDK, since the runbook covers the Video SDK flow. She then verifies that the UI and state are driven by session events, not meeting semantics.

The runbook adds one more note at this step: wrapper platforms require JS/native bridge synchronization checks.